On his Windows workstation, Oskar quit another command-line program and, in the same terminal tab, ran this:

```bash
claude agents
```

The screen appeared, but it ignored his keyboard.

The command opens agent view, the research-preview screen of Claude Code for dispatching and watching background sessions. One known cause of this symptom is a tab that an earlier program left in win32-input-mode, a state in which the tab sends key records that Claude Code didn't decode before v2.1.248. Claude Code v2.1.248 made `claude agents` on Windows respond to the keyboard when launched in such a tab. If Oskar's installation is older than that, moving to v2.1.248 or later lets him use agent view in the same tab after the other program exits.